**Lookups come before drafting when the connector is present**

Failing to query the standards graph while it is connected counts as a critical failure when Claude builds tiered versions of an ELA or science lesson, and the queries have to happen ahead of any drafting. A code printed in the teacher's lesson gives the lookup its starting point: an ELA standard code, or a Performance Expectation code from NGSS in science, is what the resolution step searches by. These rules come from the Learning Commons Knowledge Graph reference for the `k12-lesson-differentiation` skill in anthropics/k12-teacher-skills, and they apply only if that connector is available.